A CI pipeline can look green and still mislead an on-call in two ways. If it is running fewer tests, Anthropic's On-Call Kit classes that as a coverage incident rather than a quiet day. If the build has not finished, its green status proves nothing, since a lack of failures counts only once a build is complete. Both principles are shown in sample paging rows for a fictional webshop CI team, whose values are illustrations to be replaced. The rows make up the worked example in the paging policy of the kit's ONCALL.md template.